# Per-project configuration with the plugin-settings skill

Anthropic's plugin-dev toolkit is a set of seven skills for building Claude Code plugins, kept in the `anthropics/claude-plugins-official` repository. One of them, plugin-settings, is meant for three jobs: making a plugin configurable, storing per-project state, and implementing user preferences.

The pattern it teaches is a file named `.claude/plugin-name.local.md`. Such a file has two parts: a block of YAML frontmatter and a body written in markdown.

Much of the skill concerns how a plugin works with that file. It covers parsing the settings from bash scripts with sed, awk and grep patterns. It explains temporarily active hooks (hooks being a plugin's event-driven automation), built with flag files and quick-exit. Atomic file updates and validation are included, as are gitignore and lifecycle management. The real-world examples come from two plugins, multi-agent-swarm and ralph-loop.

Beyond its core SKILL.md, the skill bundles seven resources. The 3 examples are a read-settings hook, a create-settings command and templates. The 2 reference docs are parsing-techniques and real-world-examples. The 2 utility scripts are `validate-settings.sh` and `parse-frontmatter.sh`.

Skills in plugin-dev load on trigger phrases. For plugin-settings, the toolkit's README lists "plugin settings", "store plugin configuration", ".local.md files", "plugin state files", "read YAML frontmatter" and "per-project plugin settings".